The Antitrust Policy of the Model Context Protocol (MCP) project applies in every group meeting. That covers meetings of working groups, which build concrete solutions such as Specification Enhancement Proposals and reference implementations, and equally meetings of interest groups, which identify and discuss problems. A call of the Transports working group and a call of the Security interest group both fall under the policy.